Adding a plugin to an organization and modifying an existing one are both POST requests, and the path tells them apart. A POST to /v1/organizations/plugins creates, and a POST to /v1/organizations/plugins/{plugin_id} changes. In the Anthropic Go SDK the first is `client.Organization.Plugins.New` and the second is `client.Organization.Plugins.Update`, which also needs the plugin ID. The result type is `*anthropic.Plugin` either way. Below, `newBody` is an `anthropic.OrganizationPluginNewParams` and `updateBody` is an `anthropic.OrganizationPluginUpdateParams`.

```go
created, err := client.Organization.Plugins.New(ctx, newBody)
updated, err := client.Organization.Plugins.Update(ctx, pluginID, updateBody)
```